Even when a Helm install of a Claude Enterprise MCP tunnel ends in a hook error, a certificate authority (CA) may already be on the tunnel, and the cluster may be storing it. The object that can contain this CA is the `mcp-tunnel` Secret. For that reason, leave both the Secret and its namespace in place while you clean up, and fix the reported setup error instead of removing them.